**Tempted to put the old reasoning back?**

After dropping its oldest thinking to save room, an agent on Claude Haiku 5.5 runs several more turns and produces fresh reasoning. Its developer later considers resending the dropped blocks for extra context. Doing so would invalidate everything the model thought in the interval, because that newer thinking came from a history lacking those blocks. The Claude API mechanism behind this is the preserved-thinking check, which matches thinking signatures to the conversation as sent, and its rule is that a removed block is left out.